**Q: If I remember correctly, the "sandwich" structure in Claude's pptx skill means dark first and last slides with light ones in between. Is that it?**

Yes, that is the idea. In the pptx skill from Anthropic's anthropics/skills repository, which guides Claude's PowerPoint work, the "sandwich" is a way to get dark/light contrast across a deck. The title and conclusion slides get dark backgrounds, and the content slides get light ones.

The skill names one alternative: committing to dark backgrounds throughout the deck, which it says gives a premium feel. Both options appear among the design choices it asks Claude to consider before starting on the slides.